Because the call is a `POST`, a developer at a courier company asks his administrator for a key with write access so that a small linting bot can dry-run plugin repositories for Claude Enterprise. Read access would do. The Plugins API's `validate_repository` and `validate_archive` accept an Enterprise Admin API key with either `read:plugins` or `write:plugins`. A key that holds only `read:org_audit` or `read:compliance_org_data` is unable to call them.

| Marketplace operation | Scope |
| --- | --- |
| List or retrieve marketplaces (plugin collections) | `read:plugins` |
| Validate a repository or an archive | `read:plugins` or `write:plugins` |
| Set a marketplace's default installation setting | `write:plugins` |

A bot that looks up marketplaces and validates content works with `read:plugins` alone. It would need `write:plugins` only if it later started changing `default_installation_preference`.